**A submodule bump that Claude won't approve**

Ines maintains firmware and updates a submodule pointer every week. Her rules let Claude approve changes anywhere, yet these pull requests never get its approval. No edit to `.claude/approvals.yml` will change that. Under Claude Approvals, Claude doesn't approve a pull request that changes a `.gitattributes` file, a symlink, or a submodule pointer, whatever the rules say.

Other protected files, the built-in set that controls how pull requests are reviewed (such as `CODEOWNERS` or the root `REVIEW.md`), follow a conditional rule. Claude approves a change to one only if a rule applies to that file and every rule that applies says `approves`. A broad rule on `"**"` can count. A rule applies when its `paths` match, its `mode` is `enforce`, and its `if` condition is true or absent, so one applicable rule saying `comments` keeps Claude from approving.